An analytics engineer, Wei, has raw Claude Code requests and responses arriving as separate log records. She pairs them by timestamp, and the matches go wrong whenever a request is attempted more than once.

On Claude Code v2.1.274 or later, identifiers replace the guesswork. The OpenTelemetry event `claude_code.api_response_body`, logged when `OTEL_LOG_RAW_API_BODIES` is set, includes three attributes for linking:

- `request_body_id` matches the `request_body_id` of the `api_request_body` event that the response answers. That UUID identifies one attempt's request body, so the response pairs with the attempt that succeeded.
- `message.id` is the ID the API assigned to the response, the `id` field of the response body.
- `message.uuid` is the UUID of the response's final transcript entry.

Wei joins requests to responses on `request_body_id`. Adding `message.uuid` connects a transcript message to both bodies behind it.